**Q: Fields for an `allowedWorkspaceFolders` entry in Claude Desktop on 3P?**

There are three, and only the first is required:

- `path` (string) is an absolute folder path. It may start with `~` or a supported per-user variable. Subfolders are included, so you don't list them separately.
- `isDefaultSelected` (boolean) shows the folder as a chip on the new-task page and skips the trust prompt. Users can remove the chip.
- `mode` (enum) is `rw` or `ro`. Claude can read and write in a listed folder unless its `mode` is `ro`, and in Code `ro` mostly limits file tools, not shell commands.

```json
{ "path": "~/Projects", "isDefaultSelected": true, "mode": "rw" }
```

The key itself lists the folders that Claude can use in a third-party (3P) deployment of Claude Desktop.